A DevOps lead's team uses the Claude Code VS Code extension through Amazon Bedrock. Her engineers complain that Claude can't see the commands they ran in the terminal or the tabs they have open, even though shell integration works and the Attach Open File setting is on.

The provider is the cause. Claude's access to terminal commands and open tabs is unavailable on Amazon Bedrock and in other sessions that skip feature flags. This is the cause to check for anyone who uses a third-party provider or has turned off telemetry.

A second configuration has the same effect: terminal and tab access is unavailable when the `claudeProcessWrapper` extension setting is set. Anyone diagnosing this symptom should check the provider, the telemetry choice, and whether a process wrapper is set.